**Three Claude-Powered Capabilities in Campfire, Compared**

Campfire, an accounting software provider, integrated Claude to power three key capabilities in its platform. As Anthropic's case study describes them, they differ in what they take in and what they give back.

**Ember AI** is the chat interface. An accountant works with it in natural language, and it supports queries of financial data, audit support, and flux analyses with detailed commentary. A flux analysis examines how account figures fluctuate between periods. Ember also explains its logic and reasoning, shows its work, and provides source data. The case study calls this a critical requirement for accounting professionals.

**Automated bank reconciliation** starts from bank statements. It parses the statements and identifies discrepancies. One Campfire customer was moved to tears when describing this functionality as "life-changing," and said that it eliminated work that had previously consumed 80% of their bandwidth. That 80% figure reflects one customer's account of their own workload.

**Intelligent data integration** starts from data held outside Campfire. It merges that external data with Campfire records for tasks such as budget vs. actual analysis, which compares planned figures with the figures that were recorded.

Set side by side, the inputs are a natural language question for Ember AI, bank statements for reconciliation, and external data for integration. The corresponding outputs are an answer with reasoning and source data, a set of identified discrepancies, and merged data for analysis.